**Do I need a fresh AWS account for every EFS bucket?**

*Planning for two Anthropic organizations, one of which wants two buckets. Getting new accounts approved here takes ages.*

One account can hold all three. Enterprise Frontier Safeguards (EFS, in beta) allows several buckets in the same AWS account and lets several Anthropic organizations share that account. The separation happens inside it:

- Every bucket gets its own CloudFormation stack or its own Terraform folder, so your plan needs three.
- Every organization gets a bucket of its own, with its own KMS key.

Decide which bucket belongs to which organization up front, because using a bucket ties it to one organization.